**I figured any MCP SDK would be about as good as any other. Why did anyone bother inventing tiers for them?**

Users had no dependable way to tell the SDKs apart. SEP-1730, the Model Context Protocol (MCP) proposal created on 2025-10-29, introduced SDK tiers so that people could make an informed choice, and it named three problems of that time. First, nothing standardized told you which SDKs supported a given MCP feature, such as OAuth, sampling or transports. Second, it was unclear how committed each SDK's maintainers were to bug fixes, security patches and feature updates. Third, users could not see when an SDK would support a new protocol version or feature. The tiers attach stated expectations to each of those three areas.